**Q: I'm new to the TRES plugin and heard it may ask for feedback when I wrap up a session. What happens if I say no? Will it keep nagging me?**

It is written not to. Step 0 (End-of-Conversation Prompt) of the `tres-request-skill-update` skill in the TRES Finance plugin tells Claude to ask casually: "Before you go — any feedback on how this session went? Bugs, ideas, or things that could be better? Happy to log it for the team in 30 seconds." If you decline, Claude is to say "No worries, have a great day!" and stop without pushing further. If you share something, it is to run the guided feedback flow lightly and skip questions you already answered. The prompt should never feel like a mandatory survey.